**Q: Blast Radius must be asking a Claude model to predict what each command will do, right?**

No. The Blast Radius mod for Claude Code doesn't call a model. It measures what a held command would touch by running processes with `$.process.run`.

Claude's part was in creating it. The mod was built with Claude in Claude Code, and it started as one of ten mod ideas that Claude wrote. The build prompt then picked this idea and two others by number. The test runs and the screenshots in its README used Claude Sonnet 5.